A travel-planning chatbot rewrites its system prompt on every turn to include the traveler's latest itinerary. After switching to Claude Fable 5.2, live chats begin failing with 400 errors partway through, while the same conversations sent as overnight batch jobs go through.

Preserved thinking explains both results. Claude Fable 5.2 uses it, and it ties the thinking blocks in a history to what came before them. When a harness alters the system prompt, the tools, or an earlier message between requests, every thinking block after the changed point becomes invalid.

The two APIs handle this differently by default. The Messages API rejects the request. The Message Batches API drops the invalid blocks instead, so the batch jobs lost earlier thinking without raising this error.

For the chatbot, the repair is to leave the system prompt fixed and put itinerary updates in the newest turn.